`.claude/commands/generate-changelog.md` is a custom command file in the anthropics/claude-agent-sdk-python GitHub repository, the home of the Claude Agent SDK for Python. The file opens with frontmatter, a block of settings between two `---` lines, and one of those settings gives its description:

```yaml
description: Generate changelog for a new release version
```

Below the frontmatter, the file holds written instructions to Claude, starting with "You are updating the changelog for the new release."